Whether a camera control request was approved shows up in the Zoom Video SDK for Web as the boolean `isApproved`. The same payload includes a numeric `userId` and a `displayName` string, and it can carry a `reason` typed as `FarEndCameraControlDeclinedReason`, a field that is optional. The event that brings this answer, documented in the Zoom plugin for Claude, is called `far-end-camera-response-control`.

```javascript
client.on('far-end-camera-response-control', (payload) => { /* handle */ });
```